Every week a language-tutoring app uploads fresh worksheets for Claude to grade against, and its developer assumed each one would vanish once the lesson's request finished. Claude's Files API doesn't work that way. A file is retained until it is explicitly deleted or until it reaches its configured expiration, and the feature is not eligible for zero data retention (ZDR).

Persistence is what lets one upload serve many requests through its `file_id`, but it makes cleanup the app's job. The file object's `expires_at` field can be `null`, as in this excerpt of an upload response:

```json
{
  "id": "file_011CNha8iCJcU1wXNR6q4V8w",
  "expires_at": null
}
```

To remove last term's worksheets, the app can use the Files API's list operation to see what is stored and its delete operation to discard files it no longer needs.